**Effort levels on Claude Platform: how do I see what actually differs between them?**

Run a side-by-side test. Take one prompt and send it to Claude at every effort level, then compare two measurements across the runs: the number of tokens used and the time taken. Keeping the prompt the same means that each run is working on an identical request, so the token counts and timings can be lined up level by level. Anthropic provides this experiment among its thinking examples under the title "Comparing effort levels," which sends a single prompt at each level and compares tokens and time.